A Claude Skill can be requested in a single message to Claude. The message states the task, the format and the tone, then ends with a pasted example:

```
Create a skill for my weekly team update. The format: three sections, wins, blockers, and priorities, each with at most three bullets. The tone: direct and factual, written for my manager to skim. Here's an example of an update that worked well: [paste one you were happy with].
```

Users swap in their own details for the team-update ones.